When a person wants a finished vector brand mark, the Logo Generator plugin for Claude has a component written for that case. It directs Claude to produce the finished file using MegaScenes, and afterward to hand the person a link to that file. This component is called `brand-mark-drawing-megascenes`, and it is one of two items included in the plugin's Claude marketplace listing.